**Timeline: cases cited in the defamation and securities fraud templates**

The claim-chart skill in Anthropic's litigation-legal plugin cites four dated decisions in its baseline element lists for defamation and for §10(b) / Rule 10b-5 securities fraud. The lists remain subject to the controlling law of the jurisdiction.

**1964: *New York Times Co. v. Sullivan*, 376 U.S. 254.** The defamation (libel / slander) template cites this case for the actual malice standard of fault, which applies to a public figure or public official. Negligence is the standard it gives for a private plaintiff on a matter of public concern. Fault is one of four elements drawn from Restatement (Second) of Torts § 558 and the CACI 1700 series (California's pattern jury instructions). The others are a false statement of fact (not opinion), publication to a third party, and damages, with per se categories possibly obviating special damages.

**1988: *Basic Inc. v. Levinson*, 485 U.S. 224.** The securities template cites it for the reliance element, presumed under fraud-on-the-market.

**2005 and 2008: *Dura Pharmaceuticals, Inc. v. Broudo*, 544 U.S. 336 (2005), and *Stoneridge Inv. Partners v. Scientific-Atlanta*, 552 U.S. 148 (2008).** These two are the stated baseline for the six Rule 10b-5 elements. Besides reliance, the elements are a material misrepresentation or omission (an omission is actionable when there is a duty to disclose), scienter, connection with the purchase or sale of a security, economic loss, and loss causation. Scienter means intent to deceive, manipulate or defraud, or at minimum recklessness.

The securities template also names *Halliburton* / *Amgen*, without dates, as additional analysis that class certification requires. It warns that in federal court the PSLRA's heightened pleading standards apply, so scienter must be pleaded with particularity giving rise to a strong inference.